With interleaved thinking, a model such as Claude Opus 5.6 can reason after each tool result, but it does not do so every time. The feature is part of adaptive thinking, which leaves Claude to determine when a result needs more thought. When the next call is obvious, Claude Opus 5.6 often skips the thinking step and makes the call. Code that reads a tool loop should therefore accept responses that contain no thinking about the previous result.